Since her team moved to a common Claude Code cloud setup, Farah's nightly scheduled task has been starting without the issue-tracker tool she enabled for it. The same tool worked in her own environment.

The cause may be the network setting of the shared environment, which an Owner provides to members on Team and Enterprise plans. Sessions there can start without MCP connectors whose hosts aren't listed in two cases: the environment is set to **None**, or it was at any time saved at **Limited** with **Allow package managers** cleared.

An Owner makes the repair on the **Cloud environments** page in admin settings. The Owner selects **Limited** and adds the host from the connector's server URL to the **Allowed domains** field. This keeps a connector that a member enables on either a session or a scheduled task. Sessions started after the edit get the connector.